Which processor should settle a given invoice, and was its payout entered as a customer payment? The month-end-prep skill in Anthropic's Small Business plugin answers both questions from Zoho Books connector data. An invoice records the gateways it was set up to accept, such as Stripe or PayPal, in `payment_options.payment_gateways`, and that points to the settlement to expect. A payout entered as a customer payment turns up among the month's payments against invoices, each with `payment_mode` and `reference_number`, which Claude reads through `list_customer_payments`.